**Troubleshooting: an agent tool change has not taken effect in Claude Managed Agents (beta)**

**Symptom.** You updated an agent to disable a tool or narrow a web domain list, and the old settings still apply somewhere.

**Cause.** An agent update reaches new sessions only. Anything that pinned an earlier version, and any session that already exists, needs separate attention.

| Where the old settings remain | Why | Fix |
| --- | --- | --- |
| A deployment | It pins an agent version | Point each deployment at the new version |
| Another agent that names this one in the `predefined_agents` list of its `subagents` or `workflows` | It keeps the version it pinned | Update that agent as well |
| A session that already exists | The agent update does not reach it | Update the session's own tools while the session is `idle` |

**Related symptom: tools went missing after an update.** Both an agent update and a session tools update replace the entire `tools` array. An entry that you leave out is dropped, so send the toolset, the custom tools and every other entry you want to keep.

**Related symptom: in a multiagent session, only some changes reached the other agents.** This is expected. When a session update sets new `allowed_domains` or `blocked_domains` lists on the web tools (`web_fetch`, `web_search`) of the agent that the session runs, those lists also apply to every other agent in the session, starting with each agent's next turn. The enabled tools and permission policies of those other agents stay as they were. To change them, update each agent and then start a new session.

These are the field names in the Python SDK. The Java and PHP SDKs write `allowedDomains`, `blockedDomains` and `predefinedAgents`, and the C# and Go SDKs write `AllowedDomains`, `BlockedDomains` and `PredefinedAgents`.